**Q: I just finished connecting an MCP server to Claude Tag. Is there another switch to flip before Claude can use its tools? I was about to try it in a thread we started this morning.**

Start a new thread instead. Once the MCP server is connected, Claude can use its tools in new threads wherever the connector applies, and new threads pick up a custom connector on their own. Check that the channel is one the connector reaches: a server added from the **Claude's connectors** tab is on in every workspace and channel unless its host was already listed there, while one connected for a single workspace or channel, or through a new bundle, has narrower reach.